**"One or more Bill IDs not found" when matching a bill in TRES**

This error results from sending a bill's human-facing number where TRES expects its database id, so the lookup finds nothing. A related error, "Int cannot represent non-integer value", results from sending the id as a string. Both are avoided by reading the integer `id` from `erpBills.results[].id`, or from `erpInvoices.results[].id` for an invoice, and ignoring `billNumber` and `invoiceNumber` for this purpose. The field in question is `matches[].entityId` of the `matchApAr` mutation, as described by the `tres-invoice-bill-matching` skill of the TRES Finance plugin for Claude Code.